A graduate student, Anders, is building a search assistant over his lab's protocols with the Claude API. He has just received a second credential from the service that converts his text into numbers, and for now it sits pasted in a notebook cell because he doesn't know where it belongs or what to name it.

The credential is a VoyageAI API key, used to generate text embeddings (numerical representations of meaning), which Anthropic doesn't currently provide. It goes in the project's `.env` file under the name `VOYAGE_API_KEY`, alongside the Anthropic key that is already there:

```bash
ANTHROPIC_API_KEY="your_key_here"
VOYAGE_API_KEY="your_key_here"
```

Each line holds its own key, since VoyageAI requires a separate account. In Python, Anders calls `load_dotenv()` to load the file before creating the client with `voyageai.Client()`.